**`hook_durations` on the `hook_execution_complete` event**

`hook_durations` was added to Claude Code's `hook_execution_complete` OpenTelemetry event in version 2.1.359 (January 5, 2027), showing how long each hook took. That version brought a second hook-related addition, in Claude Desktop and VS Code: a warning when a `PreToolUse` hook, which runs before a tool call, ends with an error and so doesn't block the call.